**If the limit is 500 MB, can Claude read a 500 MB log file in one prompt?**

*I figured anything the Claude Files API stores can be passed to `/v1/messages` by ID.*

Those are two separate limits. The 500 MB figure is the largest file the Files API will accept for upload. Using the file in a Messages request is also bound by the context window, and a file larger than the context window makes the request return a 400 error. A 500 MB plain text file referenced in a `/v1/messages` request is a typical case: it fits the upload limit but fails when used. A successful upload and a valid `file_id` therefore don't guarantee that the content fits in a request.